# How to add and use the Claude widget on iOS

The Claude widget, part of Claude for iOS, puts chat and voice features on your Home Screen or in Today View. It is available on iOS 18 and above.

## Put it on the Home Screen

1. Touch and hold a widget or an empty area of the Home Screen until the apps jiggle.
2. Tap Edit in the upper-left corner.
3. Tap Add Widget.
4. Search for Claude and select it.
5. Tap Add Widget.
6. Tap Done.

## Put it in Today View

Swipe right from either the Home Screen or the Lock Screen to get to Today View. From there, the procedure is the same one used for the Home Screen.

## Use the three buttons

- **Chat button:** Tap it to begin a new conversation with Claude.
- **Microphone button:** Tap it and the Claude app opens instantly in dictation mode, so you can start speaking to Claude right away.
- **Camera button:** Tap it to take a photo and share that photo with Claude for analysis.

Someone who thinks of a question while cooking, for instance, can tap the microphone button and say it aloud instead of typing. Someone puzzled by a label on a package can tap the camera button and photograph it.

## Usage

Starting from the widget does not exempt an interaction from your limits. Interactions begun through the widget count toward your usage limit. The same rule covers messages sent through "Ask Claude," the App Intent that lets you query Claude from places such as Siri and Spotlight search.